Multi-model architectures on the Claude API beat a single model in exactly two measured shapes. The advisor shape has a cheaper executor consult a frontier model on hard decisions, and the orchestrator shape has a frontier model plan and delegate bulk work to cheaper workers. Each is an architecture change and must be validated as one. A design that routes a single conversation between models also inherits the model-switch costs: the prompt cache starts cold, and reasoning is lost where the new model cannot read the old one's thinking blocks.